**Decision guide: re-running the claude-cookbooks classification evaluation**

Anthropic's claude-cookbooks classification guide ships a Promptfoo evaluation whose model settings are in `promptfooconfig.yaml`. Three questions settle how to run it.

**Which model will you evaluate?** The checked-in configuration is the recorded temperature sweep on `claude-haiku-4-5`, a set of runs that vary the `temperature` sampling setting. This differs from the tutorial notebook, `guide.ipynb`, which used Claude Haiku with default sampling settings. According to the evaluation's README, current models reject a non-default `temperature`. If your target is Claude Haiku 5.5, the README's instruction is to drop the `temperature` lines from the configuration and compare models instead of temperatures.

**Are both API keys defined?** The evaluation requires two environment variables, `ANTHROPIC_API_KEY` and `VOYAGE_API_KEY`, and they must be set before the run starts:

```
export ANTHROPIC_API_KEY=YOUR_API_KEY
export VOYAGE_API_KEY=YOUR_API_KEY
```

**Is the default concurrency enough?** Promptfoo's request concurrency defaults to 4. If that suits you, run the plain command from the `evaluation` directory:

```
npx promptfoo@latest eval
```

If you would like more requests running concurrently, pass a larger number with the `-j` flag. The README's example uses 25:

```
npx promptfoo@latest eval -j 25
```